**Our admin controls plugins and hasn't enabled Sales yet. I assume that means the renewal risk audit in Cowork has to wait?**

It doesn't have to wait. The Sales plugin is optional for the renewal risk audit in Claude Cowork, so skip the plugin step and use the audit prompt directly, which works without it:

```
Audit my Q3 renewal book. For every account renewing in the next 90 days, score renewal risk red/yellow/green based on product-usage trend, recent sentiment, and open exec commitments. Explain the signal that drove each score, and publish it as an artifact I can share with leadership.
```

What the plugin adds is a starting point: `/pipeline-review` and other account-health skills already structured to score a book of business.